**When Go batch code won't build: four signature mistakes**

Go checks argument counts and types at compile time, so several misunderstandings of the Claude Go SDK's Message Batches API (asynchronous processing of Messages API requests) appear as build failures.

**`Cancel` called with two arguments.** Writing `Cancel(ctx, batch.ID)` omits a required piece. The method on `client.Messages.Batches` wants the context, the batch ID and a params struct, empty or not:

```go
canceled, err := client.Messages.Batches.Cancel(ctx, batch.ID, anthropic.MessageBatchCancelParams{})
```

**`ListAutoPaging` assigned to two variables.** The form `iter, err := ...` doesn't match, since the call yields just an iterator. Assign it to one variable, run the loop, and ask the iterator for its error afterward:

```go
iter := client.Messages.Batches.ListAutoPaging(ctx, anthropic.MessageBatchListParams{Limit: anthropic.Int(20)})
for iter.Next() {
    fmt.Println(iter.Current().ID)
}
if err := iter.Err(); err != nil {
    log.Fatal(err)
}
```

The compiler won't insist on the `iter.Err()` check, yet it is how a listing failure is detected.

**Standard creation types handed to the beta service.** Batches that need a beta feature use `client.Beta.Messages.Batches`, where every batch type has a `Beta`-prefixed twin. Renaming only the outer struct leaves a mismatch. All three layers change: `BetaMessageBatchNewParams` for `MessageBatchNewParams`, `BetaMessageBatchNewParamsRequest` for `MessageBatchNewParamsRequest`, and `BetaMessageBatchNewParamsRequestParams` for `MessageBatchNewParamsRequestParams`.

**A `[]anthropic.MessageParam` slice inside a beta request.** This one tends to survive a search for "MessageBatch", because its name lacks that word. On `BetaMessageBatchNewParamsRequestParams`, the entries of `Messages` are `BetaMessageParam`, so a slice built for a standard batch has the wrong element type.